**Does a second key double plugin throughput?**

No: a nightly inventory job and a publishing pipeline that hold different keys from one Claude Enterprise organization share the same per-minute counts in the Plugins API. Their traffic does not eat into the organization's other Admin API limits, which are separate. For reads aimed at an organization through the `organization_id` parameter, the charge goes to the key's home organization, or to the parent organization when the key was not created in one of its own.